**What triggers `must leave the wait tool available after its last message`? Nothing is running anymore.**

Finished calls don't lift the requirement. In the Claude Messages API, the wait tool has to be available after the last message for as long as `messages` contain a running result or a late result, even after every async call has ended.

This 400 error comes from a mid-conversation tool change that took the wait tool away, in one of two ways:

- A `tool_removal` block withdrew the wait tool.
- A `tool_addition` block defined a custom tool named `wait`, which replaced it.

Search your messages for both, since the fixes differ. The first needs the wait tool added back with a `tool_addition` block. The second needs the custom tool renamed, or its block removed if Claude never called it.